**Claude on AWS: telling the options apart**

AWS customers meet more than one name for Claude, and the names refer to different things.

**Amazon Bedrock** is a partner-operated platform. Two Claude integrations are documented for it, and their titles differ by a single preposition. *Claude in Amazon Bedrock* is the one labelled `bedrock-mantle`, while *Claude on Amazon Bedrock* is the one labelled `bedrock-runtime`. Quoting the identifier is the safer way to say which one a project uses.

**Claude Platform on AWS** also runs with AWS as the provider, but Anthropic operates it. That puts it in the same group as Microsoft Foundry on Azure and Claude Models on Google Cloud (Anthropic managed). Bedrock's partner-operated counterpart on Google's side is Claude Models on Google Cloud (Google managed).

Request size is one practical difference. Bedrock caps a request at 20 MB. Claude Platform on AWS accepts Messages and Token Counting requests of up to 32 MB, the same ceiling as the other two Anthropic-operated platforms. For comparison, the Google managed platform allows 30 MB, and the first-party Claude API allows 128 MB for Messages. A 25 MB Messages request is thus too large for Bedrock but fits on Claude Platform on AWS.

Request tracing is another detail to plan for. The Claude API labels each response with a `request-id` header, a globally unique value such as `req_018EeWyXxfu5pfWkrYcMdjWG`, which belongs in any support message about that request. On Claude Platform on AWS, a second identifier arrives next to it: the AWS request ID in `x-amzn-requestid`. Logging code for that platform has two IDs it can record per call.